# Timeline: One Run of the Zoom Linux Transcription Bot

This sequence follows a bot built according to the Linux transcription bot guide in the partner-built Zoom plugin, found in the anthropics/knowledge-work-plugins repository. The bot uses the Zoom Meeting SDK for Linux.

1. **Startup.** The example `loadConfig()` function pulls settings from the environment into a `BotConfig` struct with the pattern `getenv("NAME") ?: "default"`. It parses the `uint64_t` meeting number with `std::stoull` and the retry settings with `atoi`. When nothing is set, the bot is named "Transcription Bot" and has 5 join retry attempts spaced 60000 ms apart.

2. **SDK initialization.** The guide wants heap memory mode for raw data, set in the init parameters:

```cpp
init_params.rawdataOpts.audioRawDataMemoryMode = ZoomSDKRawDataMemoryModeHeap;
```

3. **Event loop.** Callbacks work only with a GLib main loop running. After including `<glib.h>`, the code creates it with `GMainLoop* loop = g_main_loop_new(NULL, FALSE);` and starts it with `g_main_loop_run(loop);`, a call that blocks until quit. The guide gives this as the fix when `onMeetingStatusChanged()` never fires following `Join()`.

4. **Joining.** For an external meeting, the bot uses an OBF token. Such a token needs the owner to be present, so the guide says to wrap the join in retry logic.

5. **Recording.** Order matters at this point: `StartRawRecording()` comes before the audio subscription.

6. **Transcription.** Raw audio goes to a transcription service such as AssemblyAI. The guide recommends streaming it in real time, which it says gives the best transcription latency.